**getAllUser() on a mid-session join**

`getAllUser()` is the Zoom Video SDK for Web method that an app iterates over when its user joins a session that is already in progress. In that situation the videos of participants who are already present won't render automatically. The Zoom plugin's video-sdk/web skill says the app must loop through `getAllUser()` manually and call `attachVideo()`, the method that returns a VideoPlayer element to append to the DOM. Details are in the skill's `examples/video-rendering.md`.